According to the Claude Cookbook guide "Summarization with Claude" (August 2024), Claude's summaries are not benchmarked against 100% accuracy. The benchmark it sets is how well the person doing the evaluation could perform the same complex task themselves. For someone summarizing long legal documents, the guide's main example, this means comparing Claude's output with the summary they could have produced on their own and judging the system on that comparison.